Seasonal interns join a forestry organization each summer, and its owner, Abel, wants to fix which connectors they can use and where their plugins may come from. He also hopes to pin their session timeout the same way.

In Claude for Government, Abel can lock an organization group setting, which is a value for people who belong to both a directory group and his organization. On his Config page he chooses the interns' group in the scope bar, expands the setting, selects **Must use this value**, and saves. The lock reaches the people that group's settings apply to.

Only three lists can be locked at this level: **Allowed connectors**, **Approved plugin sources**, and **Blocked plugin sources**. His connector and plugin goals fit, but the session timeout cannot be locked for an organization group.